**`last_revoked_reason.type`: fall back to `other`**

`last_revoked_reason.type` is the value that code reads to learn why a connection ended in Linked billing. A connection is the record that ties a customer's Claude organization to a user profile in yours. When the value is one that the code doesn't recognize, treat it as `other`. Linked billing belongs to Claude Platform OAuth, a Beta Service whose endpoints, parameters and behavior can change during the beta.